**Is a second key needed for a second organization?**

A cinema chain runs its showtime assistant in one Anthropic organization and its snack-ordering kiosk in another. The developer who manages both already has an encryption key protecting the first and would prefer not to maintain another.

Customer-managed encryption keys (CMEK) allow that on Claude Platform and Claude Enterprise: a key can be shared between organizations. The condition is that the shared key carries the Anthropic organization ID of each organization using it. He keeps the assistant's organization ID on the key and adds the kiosk's, in a key policy condition, a label, or a tag, depending on his key management service (KMS). A key that lacks an organization's ID fails Anthropic's check at **Verify** on Claude Platform, or at **Add** on Claude Enterprise.